**Just ran `ant auth login --profile admin --scope org:admin`. How do I point only my org resources at that login in Terraform?**

Add a second, aliased block for Anthropic's Terraform provider and put the organization-level profile's name in its `profile` argument:

```hcl
provider "anthropic" {
  alias           = "admin"
  organization_id = var.organization_id
  profile         = "admin"
}
```

Leave `workspace_id` out, because this block can't set it. Each organization resource or data source then opts in with `provider = anthropic.admin`, and everything else stays on the default block. Note that your login also made `admin` the active profile, which the default block follows at a terminal, so run `ant profile activate default` to put it back on a workspace login.